**Signing an RTMS connection for a Zoom Video SDK session**

For a Zoom Video SDK session, the HMAC signature for RTMS must be built with `session_id` wherever a meeting integration would use `meeting_uuid`. Video SDK payloads carry the session identifier instead of the meeting one, so the payload's `object` looks like this:

```json
"object": {
  "session_id": "session_id",
  "rtms_stream_id": "stream_id",
  "server_urls": "wss://rtms-sjc1.zoom.us/...",
  "signature": "auth_signature"
}
```

The Zoom plugin's RTMS webhooks reference shows these four fields arriving once the session's stream is ready, in the event named `session.rtms_started`.